An immunologist hopes that blood from her lupus trial can help future studies, but those studies would need to match each sample with the donor's clinical traits without learning who the donor is. Example text in Section 10.1.4 of the FDA/NIH clinical protocol template (part of the clinical-trial-protocol skill in Anthropic's anthropics/healthcare repository) describes such an arrangement.

With the participant's approval, and as approved by local Institutional Review Boards (IRBs), de-identified biological samples are stored at a Biosample Repository. They could be used to research the causes of the condition, its complications and other conditions for which affected individuals are at increased risk, and to improve treatment. The repository also receives a code-link, which allows linking the specimens with each participant's phenotypic data while maintaining the blinding of the participant's identity. She customizes this wording as needed.